**Identifying an error from its details object**

To tell one beta error from another in the Claude API, code can read a single fixed string inside the error details object. The string `"storage_in_use"` belongs to `BetaStorageInUseErrorDetails`, while `"cmek_not_ruled_out"` belongs to `BetaCMEKNotRuledOutErrorDetails`. Each details object in the Claude API's Beta reference is tied to one such value, and the field that holds it is named `error_code`.

```
error_code: "storage_in_use"
```